`discovery`, `explicit_url` and `inline` are the three `type` values for `jwks` on a Workload Identity Federation issuer in the Claude Admin API. The field tells Anthropic how to get an OIDC provider's signing keys.

- `{"type": "discovery"}` fits a provider that serves `/.well-known/openid-configuration` at the issuer URL.
- `{"type": "explicit_url", "url": "..."}` points at a JWKS endpoint directly.
- `{"type": "inline", "keys": [...]}` uploads the key set, for providers that are not reachable from the public internet.